The access ladder in Anthropic's Claude for Manufacturing plugin, normally worked down in order, has one deliberate crossover. For bulk or historical data, it skips Tier 5 (a Zapier/iPaaS bridge) and Tier 6 (screen-level automation, RPA) and goes straight to Tier 7, the scheduled export. The stated reason is that pulling three months of production history through Zapier is slow, expensive and pointless when a nightly CSV does it properly. Tier 5 is for events, such as "a work order was created" or "a quality hold was raised", and Tier 7 is for volume.